**PHP's `array` type says nothing about its contents. How do I describe invoice lines?**

*I want Claude's structured output to include a list of line objects, using the PHP SDK.*

Give the element its own class that implements `StructuredOutputModel`, the interface for output model classes, and name that class in the `itemClass` argument of `#[Constrained]`:

```php
use Anthropic\Lib\Attributes\Constrained;
use Anthropic\Lib\Concerns\StructuredOutputModelTrait;
use Anthropic\Lib\Contracts\StructuredOutputModel;

class Line implements StructuredOutputModel
{
    use StructuredOutputModelTrait;
    public string $product;
}

class Invoice implements StructuredOutputModel
{
    use StructuredOutputModelTrait;

    #[Constrained(itemClass: Line::class, minItems: 1)]
    public array $lines;
}
```

The pattern carries over to any nested list. An `Address` model with `public string $street;` is attached through `#[Constrained(itemClass: Address::class, minItems: 1)] public array $addresses;`. Both `itemClass` and `minItems` are sent in the schema and enforced by the Claude API, though `minItems` accepts only 0 or 1.